Recognizing your own upload after a failure is easier if you prepared for it when uploading. With Claude Platform's Plugins API, the preparation is to write something different for each build, such as a build number, into the version's `release_notes`. Builds that all send the same text cannot be told apart this way. Doubt resolves in one direction: a `null` value, or any other reason that you cannot decide, means the plugin or version is handled as not yours.